# The life of a Message Batch, read from its timestamps

A Message Batch is a group of Messages API requests that Claude Platform processes together. The `BetaMessageBatch` object, returned by the beta endpoint `POST /v1/messages/batches`, records the batch's history in five fields, each written as an RFC 3339 datetime string when it has a value.

Two of the five always hold a value. `created_at` marks the moment the batch was created. `expires_at` marks the moment the batch will expire and end processing, and it falls 24 hours after creation.

The other three can be null. `ended_at` receives a value only once processing ends. Processing ends when no request is left open, that is, when each one has succeeded, errored, been canceled or expired. An end time therefore says that the work is over, and it does not say that every request succeeded. `cancel_initiated_at` is specified only if cancellation was initiated, and it records when that happened. `archived_at` gives the time at which the batch was archived, which is also the point at which its results became unavailable.

Alongside the timestamps, `processing_status` summarizes where the batch stands. It is always one of `"in_progress"`, `"canceling"` or `"ended"`. No status value stands for archiving or for expiry, so those events are read from `archived_at` and `expires_at`.

| Field | Nullable | Meaning |
|---|---|---|
| `created_at` | no | creation time |
| `expires_at` | no | creation plus 24 hours |
| `cancel_initiated_at` | yes | cancellation started |
| `ended_at` | yes | processing finished |
| `archived_at` | yes | results became unavailable |